**Our Azure admin is asking which role to grant me so Claude Code can use our Foundry resource via `az login`. He says he sees "Azure AI User" in the list but isn't sure it's the right one.**

Ask for either `Foundry User` or `Cognitive Services User`, assigned to your identity on the Foundry resource. `Azure AI User` is the previous name of `Foundry User`, and the role can still show up under that older label, so what your admin sees is one of the two valid choices.

This role assignment applies when Claude Code authenticates to Microsoft Foundry with Microsoft Entra ID, as it does with an `az login` session, or with a bearer token that Entra ID issued and you pass in `ANTHROPIC_FOUNDRY_AUTH_TOKEN`. If neither role suits your needs, custom roles are an option, and Microsoft's Foundry RBAC documentation covers them.